**`issueCreate`, `issueUpdate` and their batch forms**

`issueCreate(input)` creates an issue through the Linear GraphQL API and requires `teamId` and `title`. According to the linear-api skill's reference in anthropics/claude-tag-plugins, it also accepts `description`, `priority`, `stateId`, `assigneeId`, `labelIds`, `projectId`, `cycleId`, `parentId`, `estimate`, `dueDate`, `subscriberIds` and `sortOrder`. `issueUpdate(id, input)` takes any subset of those fields. Bulk work goes through `issueBatchCreate(input: {issues: [...]})` and `issueBatchUpdate(ids, input)`.

```graphql
issueCreate(input: { teamId: "...", title: "Crash", priority: 1 }) { success }
```